When a Slack channel has seen very little recent activity, Claude is instructed to do two things: tell the user that activity is low, and report when a message was last posted there. This handling of a quiet channel is written into the `summarize-channel` command, which belongs to the partner-built Slack plugin in Anthropic's GitHub repository anthropics/knowledge-work-plugins.